**Q: We swap an agent's MCP servers partway through a session. I figured the host check only happens once, at the start. True?**

It happens at both points. In a `limited` Claude Managed Agents (beta) cloud environment with `allow_mcp_servers` off (the default), session creation is rejected if an MCP server's host is not in `allowed_hosts`. The same check runs when a session update changes `mcp_servers`, spelled `mcpServers` in Java and PHP, `McpServers` in C#, and `MCPServers` in Go.

Plan for the swap by listing the host of every server the session will use. Be selective, though: each host in `allowed_hosts` is also open to code in the sandbox, so include only the hosts of MCP servers that you operate or trust.